Editing one range on an organization's IP allowlist produces an `org_ip_restriction_updated` activity in the Compliance API feed, `GET /v1/compliance/activities`. The old value appears only if the range itself was altered, under `previous_ip_range`. The post-change value is under `ip_range`, which is missing for changes not aimed at a single range and for activities older than that field. If the edit switched the range on or off, the resulting state (true for active, false for saved but inactive) is given in `ip_range_active`; otherwise that field is omitted.